# How to redirect a stalled hill-climb toward latency or cost

Quality gains on a Claude-powered agent eventually dry up. This procedure for the `/claude-api hillclimb` loop, which scores each change against a fixed eval, covers confirming the stall and choosing a new aim.

**1. Judge the trend by intervals.** Rising point estimates can deceive. If several rounds in a row leave overlapping intervals, the score hasn't moved beyond noise, and a plateau is likely.

**2. Look at the engagement column.** Each round should track, separately from the score, how often the tuned mechanism fired: memory writes, tool calls or produced artifacts. A wiring probe before the loop establishes that the mechanism *can* operate; this column reveals whether it *did* in a given round. It keeps "never engaged" distinct from "engaged without helping."

**3. Categorize before editing more content.** Sort the remaining train-split failures (the cases read while iterating) by root cause. Some are real gaps in the artifact being tuned, while others come from grader disagreement or from harness and infrastructure faults, which another content round can't fix.

**4. Find the headroom.** With the original goal plateaued, review the guardrail metrics (those meant to hold steady) and perf fields such as cost and latency. The candidate is whichever untried one has the most room.

**5. Ask before switching.** The goal belongs to the user, who may consider it met. Offer the new target and wait for agreement.

**6. Run the round under a constraint.** Point the analyzer, which reads failures and proposes changes, at the new target, with the requirement that gains already won must not regress.

**7. Finish.** Stop when no metric has obvious room remaining, or present the best result so far and ask how to proceed.